Diners will soon book tables through a restaurant group's agent, which calls availability and booking functions on the group's backend. The team must decide between writing its own event handling and leaning on a library.

For Claude Managed Agents, these functions are custom tools, which your application executes. For a client that real users depend on, the choice goes as follows:

- If no call needs approval, use the SDK's session tool runner, offered in Python, TypeScript and Go.
- With approvals, meaning a tool with the `auto` or `always_ask` permission policy, start from the "Reference: Custom Tool Loop" pattern, written in Python and TypeScript.
- Start from that same loop for calls longer than the runner allows (325 seconds, which Go's `ToolTimeout` changes) or in another language.
- For a session that starts workflow runs, use a loop that follows runs.

If cancellations are set to `always_ask`, the team starts from the reference loop.